After every close-up view, a map-editing agent's next click lands far from the street it just inspected. The developer had added logic that treats those positions as offsets inside the enlarged crop.

That logic should go. With the computer use toolset (`computer_toolset_20260801`) on the Claude API, Claude Opus 5.5 expresses positions in one space only: the pixels of the full-display screenshots that the application returns, with the origin at the top left. This covers every `coordinate`, `start_coordinate`, and `region` value, and the `[x, y]` position that `cursor_position` (empty input) reports as text. A `zoom` changes nothing; later coordinates still refer to the full screenshot, never the zoomed image. One conversion does remain necessary: if screenshots are scaled down before being returned, Claude's coordinates must be scaled back up before they are applied to the real display.